`renderVideo()` is a deprecated method in the Zoom Video SDK for Web, according to the video-rendering guide in the Zoom plugin, a partner-built Claude plugin in Anthropic's `knowledge-work-plugins` repository. The guide labels its instruction a critical rule and words it this way: "NEVER use `renderVideo()` - it's deprecated. Always use `attachVideo()`." The replacement is called on the media stream:

```javascript
const element = await stream.attachVideo(userId, VideoQuality.Video_360P);
```